**Users of my app often wander off for lunch mid-chat. How long will a message thread wait for them?**

Not that long. For message threads, the Claude API beta feature in which the API keeps the conversation and later requests send only new messages, two limits matter:

- Expect a thread to expire 5 minutes after the last response that the API stored.
- The API deletes every thread no more than 1 hour after its last use.

When the user comes back and the thread is gone, the request returns a 404 error with `error.details.error_code` set to `thread_not_found`. Handle that code by sending the full conversation again and starting a new thread. This recovery depends on your app having kept its own copy of the conversation.